**A colleague told me the "Claude Code in an Hour" session has a real demo that goes all the way to a commit. Is that right?**

Your colleague is right. Anthropic's on-demand webinar "Claude Code in an Hour: A Developer's Intro" includes a live demo in which Claude Code, a tool for delegating coding work from the terminal, tackles a real development task end to end. The demo walks through exploring code, debugging, testing and shipping a commit. The session also has an explanatory side: it walks through how Claude Code actually works under the hood.